A university IT developer is about to publish the first Claude extension for admissions staff. He has set aside time to write setup code that creates a default place to store it, because his organization has never uploaded anything.

That setup code is unnecessary. In the Plugins API for Claude Enterprise organizations, plugins are stored in containers called marketplaces, and an upload that names no marketplace goes to the **library marketplace**. This is an organization-owned marketplace with the source `manual`, meaning its plugins are uploaded instead of synchronized from Git. It comes into existence the first time something is uploaded to it.

So the developer sends `POST /v1/organizations/plugins` with an Enterprise Admin API key holding `write:plugins` and leaves the marketplace unnamed. The plugin object's `marketplace_id` identifies where it lives; reading the plugin back later requires `read:plugins` as well.